# Design note: a shared helper for Skill-backed requests

Several internal tools call the Claude API with the same custom Agent Skill, an uploaded folder of instructions, scripts and resources that runs through the code execution tool. One Python SDK helper makes those calls for all of them.

```python
client = anthropic.Anthropic()

def run(prompt, version):
    try:
        return client.messages.create(
            model="claude-opus-5-6",
            max_tokens=4096,
            container={
                "skills": [
                    {
                        "type": "custom",
                        "skill_id": "skill_01AbCdEfGhIjKlMnOpQrStUv",
                        "version": version,
                    }
                ]
            },
            messages=[{"role": "user", "content": prompt}],
            tools=[{"type": "code_execution_20250825", "name": "code_execution"}],
        )
    except anthropic.BadRequestError as e:
        if "skill" in str(e):
            print(f"Skill error: {e}")
        else:
            raise
```

**`version` is a required argument.** The API treats a missing `version` like `"latest"` and runs the newest upload from anyone in the workspace. The helper makes callers state their choice: a specific version ID in production, `"latest"` during development.

**Callers cannot edit the Skills list.** Skills are written into the system prompt in a fixed order, so for tools that use prompt caching the list is part of the cached prefix. The same list in the same order hits the cache, and a different list misses it. A pinned version also protects the prefix, whereas with `"latest"` a new version that alters the Skill's description can invalidate it.

**Calls share no environment.** The helper passes no container ID, so every call starts in a fresh, isolated container. A tool that must reuse a container has to specify an existing container ID, which this helper does not do.

**Errors split two ways.** `anthropic.BadRequestError` is caught and its text is searched for `skill`. Matches are handled as Skill problems, and other bad requests propagate to the caller through `raise`.